**When does a `claude -p` or Agent SDK session compact by default?**

With no auto-compact window configured, the point at which a session compacts depends on the model in use, because Anthropic tunes the size for each model. This holds both for non-interactive Claude Code runs started with `claude -p` and for sessions run through the Agent SDK. The name of this per-model default window is `auto`.